# Archiving an MCP tunnel in the Claude Console

MCP tunnels on Claude Platform, which are in research preview, route traffic from Anthropic to MCP servers running in your private network. When a tunnel is no longer needed, you retire it by archiving it in the Claude Console.

## Before you start

Confirm that you hold the admin role in your organization. Admins can create and archive tunnels, rotate the tunnel token, and manage certificates. The developer role lets you view the **MCP tunnels** page and each tunnel's details, but it does not let you change them.

Also confirm that you really want this tunnel gone. Archiving is permanent, and it takes effect immediately: the tunnel stops accepting connections as soon as you archive it.

## Steps

1. In the Claude Console, open the MCP tunnels page at `platform.claude.com/workspaces/default/resources/mcp-tunnels`.
2. Use the workspace picker in the sidebar to select the workspace that holds the tunnel. Tunnels are workspace-scoped, meaning that each one belongs to the workspace that was selected in the Console when it was created.
3. Find the tunnel in the list. Each tunnel is identified by the name it was given at creation.
4. Open the row menu for that tunnel and select **Archive**.

If several tunnels have similar names, open the detail page first and compare the **Domain** value in the **Connection** section, which has the form `abcd1234.tunnel.anthropic.com`, with the domain you intend to retire. That check costs a moment, whereas archiving the wrong tunnel cannot be reversed.